The **Auto-join channels** table in Claude Tag holds Slack channel name patterns. When a public channel is created or renamed and its name matches one of them, Claude joins it, provided the **Enable Claude Tag** switch covering that channel is on. The table doesn't reach private channels, which still need an invite. To add Claude to a channel that already exists, invite it as usual.